**The prompt wording "Only do one websearch and be concise"**

"Only do one websearch and be concise" is a sentence appended to research questions in the Claude Cookbook recipe "The one-liner research agent" (September 12, 2025), which uses the Claude Agent SDK in Python. It limits the agent's searching from inside the prompt text passed to `send_query()`, the recipe's research function. In the recorded runs that included this wording, the agent called the built-in WebSearch tool once.

```python
result1 = await send_query("What is Anthropic? Only do one websearch and be concise")
```

```
🤖 Using: WebSearch()
✓ Tool completed
🤖 Thinking...
```